# Troubleshooting: cost or accuracy shifted after switching Claude models

**Symptom.** A workload on the Claude API moved to a newer model with its prompts untouched, and the cost per task rose or accuracy looks lower than it should.

**Possible cause: legacy prompt patterns raise spend.** Anthropic tested this on 44 support tickets under six system prompts, each a clean prompt plus one older pattern. Running Claude Opus 4.8-era prompts as they were on Claude Opus 5 made each ticket 36% more expensive than on Claude Opus 4.8, with accuracy unchanged. The remedy is a prompt audit: reread the prompt against the current model and strip the leftovers.

**Possible cause: legacy patterns suppress accuracy.** In the same evaluation, three removals each gave Claude Opus 5 back 7 to 11 accuracy points:

- the retired thinking setting
- rules that contradict one another
- a scratchpad built by hand into the prompt

**If the move was Claude Sonnet 4.6 to Claude Sonnet 5.** The measured payoff from an audit was a lower bill, not better answers. Cost per ticket fell 14%, and accuracy held level, with differences inside the noise.

**Also check the effort level.** Effort is a per-request control that trades cost for intelligence, and its default is not the same on every model. Claude Opus 5.5 defaults to `medium`, while Claude Sonnet 5.5 defaults to `high`. A service that never sets effort and moves between those two models changes effort level along with the model, so note which level each side ran at when comparing cost per completed task.